Claude's new Organization settings menu, announced by Anthropic on Dec 10, 2026 for Team and Enterprise plans, arranges its pages in sections that can be collapsed. Search and a notifications bell are placed at the top of the page. One condition applies to notifications: Enterprise organizations with Home keep using Home for them.